**Starting the conversion of a shared web project into a skill**

Making a skill out of a shared Claude for Government Web project is the job of the project's creator. Three preparations come first in Claude Desktop: import the project, accept its instructions, and make its files readable. With the project open, the creator sends one message. Its attachments are whatever files teammates had added to the project, and its text is a ready-made prompt, copied from the docs page called Replace shared projects.